**What `max_content_bytes` counts as content**

`items.traces.max_content_bytes`, in the Anthropic Terraform provider's `anthropic_telemetry_destinations` data source, caps the bytes of content in one span exported to a telemetry destination. The word "content" has a defined meaning for this limit. It covers model prompts and responses, and it also covers tool inputs and outputs.

```
items.traces.max_content_bytes
```